**Q: I'm new to the Zoom SDKs. I turned logging on, but where do the files end up?**

The default location depends on the platform. The Zoom plugin for Claude, in Anthropic's knowledge-work-plugins repository, lists these defaults in its SDK logs reference:

| Platform | Default location |
|---|---|
| iOS | App's Documents directory |
| Android | App's files directory |
| Windows | `%APPDATA%\ZoomSDK\` |
| macOS | `~/Library/Logs/ZoomSDK/` |
| Linux | Working directory |

On the two mobile platforms, the logs sit in a directory belonging to your app. Windows and macOS each use a named `ZoomSDK` folder, and on Linux the Zoom SDK logs go to the working directory.